A support engineer pasted a long stack trace into Claude Code with a request to diagnose it. An hour later she wants to ask again and starts hunting for the original trace, unsure whether a recalled prompt still carries what she pasted.

Claude Code's command history handles this. When she recalls a prompt that included pasted text, for example with the `Up` arrow, and resubmits it, Claude Code sends the full pasted content again. The stack trace goes along without a second paste.

There is an exception. The pasted content may have been cleaned up since the prompt was first sent. In that case Claude Code doesn't send the literal `[Pasted text #N]` string that refers to the paste. The full resend therefore applies while the pasted content still exists.